**I've been copying rules from the law-student plugin's MBE explanations straight onto flashcards. They're checked before I see them, right?**

No. In Anthropic's claude-for-legal repository, the `/law-student:bar-prep-questions` skill ends its MBE (Multistate Bar Examination) answer explanations with a citation check that says the opposite: the rules and any cases cited "were generated by an AI model and have not been verified." The same notice warns that AI-generated rule statements are sometimes wrong on elements or confused across jurisdictions. Before you commit a rule to memory for the bar, the skill asks you to cross-check it against your prep course outline or a jurisdiction-specific source. Do that check before the rule goes on a flashcard.